**Browser setup for staying signed in to Claude in web Office**

Users who want to stay signed in between browser sessions of Office on the web should check their window, their browser and their profile. The window should be non-private, the browser should be something other than Safari, and the profile should both retain site data and permit it for embedded sites. That combination is the recommended way to preserve the sign-in to the Claude for M365 add-in.